**Q: Someone on my team swears Claude Haiku 4.5 gets switched off on October 15, 2026. True?**

Not quite. Anthropic's commitment is that Claude Haiku 4.5 will be retired no sooner than October 15, 2026. That date is the earliest point at which retirement could happen, and it is not an announced shutdown day. It falls one year after the model's release on October 15, 2025. For planning purposes, count on Claude Haiku 4.5 being available up to that date and don't assume anything beyond it. Since the model already carries the status Active (legacy), it makes sense to consider moving to Claude Haiku 5.5, the current Haiku model.